Employee representation is item 6 of the outside-counsel briefing request in the international-expansion skill of Anthropic's employment-legal plugin. The item asks whether the country has works council, employee representation, union or collective bargaining requirements, and at what headcount they trigger. It goes on to ask what consultation or co-determination rights apply. It ends by asking whether any sectoral collective agreement covers the company even if the company is not unionized.